**Get, Update and Archive Federation Rule**

Get Federation Rule, Update Federation Rule and Archive Federation Rule are beta endpoints of the Claude API, each aimed at one federation rule identified by `{federation_rule_id}`. They retrieve, update and archive the rule, in that order:

```
GET /v1/organizations/federation_rules/{federation_rule_id}
POST /v1/organizations/federation_rules/{federation_rule_id}
POST /v1/organizations/federation_rules/{federation_rule_id}/archive
```

Every one of them requires an OAuth access token with the `org:admin` scope. Admin API keys are not accepted.